Only half of a language-learning app's Claude API traffic is tested. Grammar correction has an eval with known right answers; the nightly lesson generator has none. The developer would like to cut costs on the generator and wonders whether a passing grammar eval is enough reassurance.

It is not, because an eval cannot validate a change to a path it does not cover. What happens next depends on the type of lever:

- **Free wins**, such as batch processing or prompt caching, lower spend without lowering output quality. They can be applied to the generator and measured on cost only, with the write-up saying so.
- **Tradeoffs**, meaning effort, budgets or model choice, exchange cost for intelligence. On the generator they stay unapplied proposals.

A minimal eval of about 20-30 frozen real generator requests is the cheapest thing that could clear a tradeoff there.